**MCP access worked, then vanished once the token expired. Why wasn't it renewed?**

*Claude Managed Agents, `mcp_oauth` vault credential. I supplied just `mcp_server_url`, `access_token` and `expires_at`, expecting renewal to be automatic.*

Renewal depends on the credential's `refresh` block, which yours lacks. That block is what enables auto-refresh, and its `token_endpoint` is the URL where Anthropic posts the `refresh_token` grant. For Notion it looks like this:

```json
"refresh": {
  "refresh_token": "<refresh token>",
  "client_id": "<your OAuth client_id>",
  "token_endpoint": "https://api.notion.com/v1/oauth/token",
  "token_endpoint_auth": { "type": "none" }
}
```

Omitting `refresh` entirely is correct when you only have an access token with no refresh capability. The credential then works until the token expires, after which the agent loses access, which is what you saw.